**Six weeks without polling: how to catch up**

An activity poll can't bridge a six-week outage of a job that exports Claude Enterprise remote sessions from the Claude Compliance API. The recovery is to list all sessions once using the default order and then restart `order_by=updated_at` polling. The reason is a time window checked on a poll's first page: only a value within the last 30 days is allowed for `updated_at.gte` or `updated_at.gt`.